**How do I let Claude decide how much to reason on a Claude API request? I don't want to guess a number of tokens.**

Use adaptive thinking, the Claude API setting for cases where you want Claude to control when it thinks and how much. You turn it on with the `thinking` request parameter:

```json
{
  "thinking": {"type": "adaptive"}
}
```

In this mode, Claude determines the thinking depth separately for each request. That removes the number you were worried about: adaptive thinking has no token budget to tune. Your code states the mode, and the decision about depth moves from your configuration to Claude. Check that the model you call supports adaptive thinking before adding the parameter.